**Can't open Logs or archive a workspace in the Claude Console? (Claude Platform on AWS)**

Several Claude Console tasks on Claude Platform on AWS share one prerequisite. They include reading **Logs**, turning on the Compliance API from the **Compliance** page, and using the **HIPAA compliance** card, which also requires the organization to have an active private offer. Asking for higher rate limits, setting monthly spend limits, registering an AWS KMS key, and creating, renaming, or archiving a workspace belong to the same group. Each needs a sign-in with the **Admin** role, not **Developer**.